The connector route is the first way listed for registry searches in Anthropic's Clinical Trial Forecast skill, in runs that have an outside registry route. The sub-agent calls the connector's search tool with the same filters as the query in `registry/queries.json`: condition or intervention, the statuses, the phases, and the date range taken from `advanced_query`. It asks for as many results as the group keeps, which is the group's cap. A filter that the connector cannot apply is reported in the query's note.